# Timeline: One Library Lookup Through Claude Tool Use, Moment by Moment

A library kiosk lets `claude-opus-5-6` check the shelves through a tool. The kiosk calls the Claude Messages API with raw HTTP, and one lookup takes two requests.

**Moment 1: the kiosk asks.** The first request carries the patron's question and a top-level `tools` array. The entry has a `name`, a `description` and an `input_schema`, which declares the tool's arguments:

```json
"tools": [{
  "name": "check_shelf",
  "description": "Check whether a book is on the shelf",
  "input_schema": {
    "type": "object",
    "properties": {
      "title": {"type": "string", "description": "Book title"}
    },
    "required": ["title"]
  }
}]
```

**Moment 2: Claude requests a call.** The response includes a `tool_use` block. Its `name` repeats `check_shelf`, and its `input` object fills in the declared argument, here `{"title": "Middlemarch"}`.

**Moment 3: the kiosk looks up the book.** It reads `input.title` and obtains an answer from the catalog.

**Moment 4: the kiosk reports back.** A second request goes to `/v1/messages`. It includes the same `tools` definition again, and its `messages` array has three turns:

```json
"messages": [
  {"role": "user", "content": "Is Middlemarch available?"},
  {"role": "assistant", "content": [
    {"type": "text", "text": "Let me check the shelf."},
    {"type": "tool_use", "id": "toolu_abc123", "name": "check_shelf", "input": {"title": "Middlemarch"}}
  ]},
  {"role": "user", "content": [
    {"type": "tool_result", "tool_use_id": "toolu_abc123", "content": "2 copies on the shelf"}
  ]}
]
```

The middle turn replays Claude's reply, with both its text and its `tool_use` block, under the `assistant` role. The last turn uses the `user` role and holds a `tool_result` block, the container for the tool's output. Both blocks live inside their message's `content` array, and the result's own `content` is a plain string.